**A 400 error after pointing old code at Claude Sonnet 5**

A greeting-card generator has a shared request helper that adds a `temperature` value to every call. After the developer changes the model to `claude-sonnet-5`, each request fails with a 400 error, although the prompt is unchanged.

The helper is the cause. On Claude Sonnet 5, setting `temperature`, `top_p`, or `top_k` returns a 400 error. Any one of the three parameters is enough, so replacing `temperature` with `top_p` or `top_k` produces the same failure.

The fix is to leave all three fields out of requests to Claude Sonnet 5. The developer should check the helper, its default settings and any configuration file that injects these parameters. If the helper serves several models, it can drop `temperature`, `top_p` and `top_k` whenever the target is Claude Sonnet 5.